**`GET /health` on the hosted research agent**

`/health` is one of the two routes exposed by the FastAPI server that wraps the Python Claude Agent SDK research agent in the Claude Cookbook notebook "Hosting your agent". After the docker-compose container has started, a GET request to it on port 8000 returns status 200 with a small JSON body.

```bash
curl -s http://localhost:8000/health
```

The response is:

```json
{"status":"ok"}
```